**I'm new to due diligence tooling. We spend ages collecting comps and benchmarks by hand. Does Anthropic's Financial Analysis Solution connect to anything that would help with that?**

It does. For deal and company data, Anthropic's Financial Analysis Solution (FAS) integrates with three providers: Daloopa, Morningstar and PitchBook. FAS is Anthropic's foundation for building AI agents aimed at financial services work, and these integrations let such agents pull deal comparables, financial metrics and industry benchmarks automatically. The stated purpose is due diligence workflows, so the collecting you describe is the kind of step that an agent can take on through the Daloopa, Morningstar and PitchBook connections.